**If prefill and extended thinking conflict, the Claude API will warn me, won't it?**

It won't return an error. Take a request to a Claude 4.5 or earlier model whose last message is an `assistant` prefill, such as this one:

```python
{"role": "assistant", "content": "The answer is ("}
```

If that request also sets `thinking.type` to `enabled`, the Claude API accepts it and treats extended thinking as off for that request. Claude continues your prefilled text, and the response's `content` contains no `thinking` block. That missing block is how the conflict shows up.

Other prefill mistakes on these models are louder: trailing whitespace in the prefill, or setting `output_config.format` in the same request, each returns a 400 error.